**Finding what changed in a long prompt**

When a prompt cache misses and the prompt is long, a developer can be left guessing which part changed from one request to the next. The Claude API offers a way to replace that guess with an answer: it can compare consecutive requests and locate where the prompt prefix (the beginning stretch of the prompt) diverged, which shows the reason for the miss. Anthropic calls this feature cache diagnostics.